**Q: I'm new to Zoom's developer tools and I work in Unity. I saw that the Zoom plugin for Claude has something Unity-specific. What is it meant to help with?**

That is the Unity Video SDK skill, part of the partner-built Zoom plugin in Anthropic's knowledge-work-plugins repository on GitHub. The plugin as a whole helps Claude plan, build and debug Zoom integrations, and this skill covers three jobs. The first is integrating the Zoom Video SDK wrapper into a Unity project. The second is building custom video interaction experiences inside a Unity scene. The third is mapping session lifecycle events and participant events into Unity's game loop and UI. For Zoom's own documentation, the skill points to https://developers.zoom.us/docs/video-sdk/unity/.